**The `tool_use` block**

A `tool_use` block in the Claude Compliance API's Get chat messages response records a tool invocation requested by the assistant. `name` is the tool invoked, `id` is the tool-use ID (such as `toolu_01AbC...`, or null), and `input` holds the arguments as a JSON-encoded string. When applicable, `integration_name` names the integration providing the tool, and `mcp_server_url` gives the base URL of the providing MCP server, limited to scheme, host and path.